**Data Analyst subagent in the Multi-Agent Research System demo**

The Data Analyst is the subagent (a helper agent with a delegated task) that extracts metrics and generates charts in the Multi-Agent Research System, the Python `research-agent` demo in `anthropics/claude-agent-sdk-demos`. It has four tools: `Glob`, `Read`, `Bash` and `Write`. Its output goes to two places. PNG visualizations are stored in `files/charts/`, and data summaries are stored in `files/data/`.